**The tag endpoints accepted my old project ID without complaint after the claude.ai project was upgraded. Doesn't that prove the old ID is still fine?**

It proves only that the ID is valid. The project tag endpoints, which are in beta under the header `ce-project-tags-2026-10-09`, accept both IDs after an upgrade, but the IDs refer to two separate projects. Upgrading archives the classic project and creates an upgraded project in the new projects experience, and new work runs in the upgraded one.

A tag that you set with the classic ID after the upgrade stays on the classic project and never reaches the upgraded project. If your aim is to tag what the team does from now on, send the upgraded project's ID.